Applications pile up on the desk of Marcus, a fraud analyst at a credit union. Checking each applicant's documents for signs of fraud takes him about half an hour, and the queue grows faster than he clears it.

An example of shortening that cycle appears in Anthropic's November 2025 article "Building AI agents for startups." Inscribe uses Claude-powered AI Risk Agents, which automate document verification, fraud detection and risk analysis while maintaining strict data privacy standards. According to Anthropic, Inscribe reduced fraud review cycles from 30 minutes to 90 seconds and saw a 70x increase in review output for its financial institution customers. The article files Inscribe under scaling operations, where it says startups using agents get lower costs, faster execution and capabilities beyond team size.